**Q: Before I write verification code for the transparency log, which event fields have gotchas?**

Two fields on an Access Transparency `anthropic_access` event deserve attention. The transparency log (beta) is your organization's append-only, signed record of these events, which you can verify independently of Anthropic's serving systems.

The first is `transparency_log_leaf_index`, an integer that gives the event's position in that log, counting from zero. It's present whenever the event has a leaf and absent otherwise, so test for the key before reading it.

The second is `workspace_uuid`, the UUID of the workspace that owns the accessed content. It isn't one of the log's leaf fields, so an inclusion proof doesn't cover it. Even after a proof checks out, the `workspace_uuid` value that you read from the Compliance API Activity Feed remains outside what was verified.